**Q: I tested effort levels on my Claude chat app. Most turns are fine at the lower level, but a few get worse. Do I have to pick one level for the whole conversation?**

No. What you found is a mixed curve, where only some tasks flip between passing and failing as effort (the depth of thinking and tool calls) changes. In that case you can vary effort between user turns: keep routine turns at the lower setting and raise it only for the turns that need more.

Use the per-message form of effort in the Claude API, because it keeps the cached prefix. Changing top-level effort partway through a session invalidates the prompt cache. Before building on it, check Anthropic's per-message effort documentation for where the form is accepted, when a change takes effect and how long it holds.